# Credentials entered at connection time in Claude connectors

For a remote MCP server that uses OAuth, Claude needs a client identity at the authorization server. Claude can register one itself, or Anthropic can hold one that the developer created. The `custom_connection` authentication type takes another route: each customer supplies the OAuth client that Claude should use. It therefore depends on every customer being able to create an OAuth client in the developer's product, and in practice an administrator usually sets up the connector for the organization. Where customers can't create clients, the developer should use a Client ID Metadata Document (CIMD) or Dynamic Client Registration (DCR).

## The form

A user who adds such a connector sees a form. **Server URL** appears when the listing uses a URL pattern, a regular expression that each customer's URL must match, and Claude rejects any URL that doesn't match. The other fields are **OAuth client ID** and **OAuth client secret**. The developer decides which of these two to ask for and marks each as required or optional.

## Blank optional fields

An optional field left empty changes how Claude signs in. Without a client secret, Claude uses the client ID as a public client. Without a client ID, Claude returns to its standard order: Anthropic-held credentials for that URL if Anthropic holds any, CIMD next, and DCR last.

## Retiring the form

A developer may later stop asking for credentials. Connections that were made with user-entered credentials continue to use them, and an organization keeps seeing the form until nobody in it still has the connector.